**What should the options look like for a triage agent that routes to subagents? Claude Agent SDK, Python.**

The orchestrator delegates through the `Agent` tool, so list `"Agent"` in `allowed_tools` next to any MCP tools it uses, and register the subagents under `agents`:

```python
triage_options = ClaudeAgentOptions(
    model=CLAUDE_MODEL,
    system_prompt="Route each expense to the appropriate subagent. Delegate to approver if under limit, escalator if over.",
    mcp_servers={"expense": policy_server},
    allowed_tools=["Agent", "mcp__expense__check_policy"],
    agents={"approver": approver, "escalator": escalator},
    setting_sources=[],
    permission_mode="default",
)
```

Four names come from your own code. `CLAUDE_MODEL` holds the model name, `policy_server` is an in-process MCP server containing the `check_policy` tool, and `approver` and `escalator` are `AgentDefinition` objects. The system prompt refers to the subagents by the same names used as keys in the `agents` dictionary.